Rafael has spent weeks on a multiplexing design for Model Context Protocol (MCP) connections. Two participants like it, one still has open objections, and he wonders whether to take it to the Core Maintainers now to save time.

His design is being developed in the MCP Transports Working Group, which evolves MCP transport bindings, and the group's workflow puts that step last. A solution is presented to Core Maintainers as an SEP, the proposal that goes through the SEP process, after the group reaches consensus under its decision-making process. Spec changes need group consensus followed by Core Maintainer approval, and breaking or fundamental ones also need wider review. Rafael keeps iterating on the design to address the group's feedback and prepares the SEP once consensus is reached.